Staring at an empty prompt file, a developer for a meal kit subscription wonders what belongs in it. The goal is to sort subscriber messages, and the first attempt asked Claude for a long analysis that nobody on the support team read.

A ticket classification prompt for the Claude API has a compact shape. It contains the text of the support request, and it asks Claude for two things: a one-sentence summary of the request and its intent, meaning the category label that describes what the customer wants.

For a subscriber who writes that this week's box hasn't arrived, the response would look like this:

```
<summary>The user wants to know where their delivery is.</summary>
<intent>Order Tracking</intent>
```

Anthropic's example routing prompt asks for the summary first and the intent second, each in its own XML tags.